The canva-creator skill in Anthropic's Small Business plugin gives Claude a routine against caption voice drift, the slide from a brief's tone into generic marketing copy over a long calendar. Before drafting, Claude anchors on 2–3 voice markers from the brief, for example "casual, friendly, uses light humor". It then re-reads the first draft caption before writing each new one. If the owner flags a voice mismatch on any caption, Claude re-reads that caption and flags it as the recalibration point for the remaining drafts.